To read Vuetify component or directive APIs, an agent has `get_component_api_by_version` and `get_directive_api_by_version`. Installation is covered by `get_installation_guide`, features by `get_feature_guide` and `get_feature_guides`, FAQs by `get_frequently_asked_questions`, and release notes by `get_release_notes_by_version`. There is also `get_exposed_exports`. All eight are documentation tools of Vuetify MCP, the hosted Model Context Protocol server listed on the Claude marketplace.